**How do I assemble `event_delta` fragments? What's `index` for?**

In Claude Managed Agents (beta), the `delta` of an `event_delta` event has `type: "content_delta"`, a `content` text block and an optional numeric `index`. The `content` is a partial element of the `agent.message` content array, in the same shape that the buffered (final) `agent.message` carries. The id and text below are placeholders:

```json
{
  "type": "event_delta",
  "event_id": "EVENT_ID",
  "delta": {
    "type": "content_delta",
    "content": { "type": "text", "text": "Your order " },
    "index": 0
  }
}
```

`index` names the entry of the content array where the fragment lands. When the index is new, insert the content as that entry. Otherwise, append it to the existing entry. Deltas are best-effort, so take the complete content from the buffered event.